**Q: I've run enough binder screens to want negatives that look like my designs, not just junk sequences. Does the Binder Gauntlet PD-L1 panel include anything like that?**

It has two, listed under the role "negative — format-matched" in the PD-L1 reference panel of the binder-gauntlet skill in anthropics/life-sciences. One is Neoleukin-2/15, a published de novo miniprotein that binds an unrelated human cytokine receptor, taken from the Neoleukin-2/15 chain of PDB entry 6DG6. The other is an affibody directed against another, unrelated human receptor, taken from the affibody chain of PDB entry 3MZW. The sample's `fetch-sample.sh` script downloads both entries into `controls/`. They sit alongside two other negatives, shuffled PD-1 (no fold) and barstar (folded, unrelated).